**New to this. Does the ShipBob connector for Claude cover anything beyond inventory, orders and products, like invoices?**

It does. Outside its inventory, order and product tools, the ShipBob connector for Claude offers three more: `channels-get-channel`, `ask-analytics` and `billing-get-invoices`. Invoices are covered by `billing-get-invoices`, the one tool with a `billing-` prefix. The tool `channels-get-channel` is likewise the only one in the `channels-` group, and `ask-analytics` is the analytics tool. Every other tool in the ShipBob connector's list starts with `inventory-`, `orders-` or `products-`. ShipBob builds and maintains the connector, which is included for every ShipBob merchant.